**We're switching our cURL scripts to a Claude API key that covers our entire organization. Is swapping the key enough, or do the requests change too?**

The requests change. A key scoped to the whole organization requires one more header, `anthropic-workspace-id`, whose value is a workspace ID of the form `wrkspc_...`. Send it alongside the three usual headers, replacing the placeholder below with your real workspace ID:

```bash
curl https://api.anthropic.com/v1/messages \
  -H "Content-Type: application/json" \
  -H "x-api-key: $ANTHROPIC_API_KEY" \
  -H "anthropic-version: 2026-10-21" \
  -H "anthropic-workspace-id: wrkspc_..." \
  -d '{
    "model": "claude-opus-5-6",
    "max_tokens": 16000,
    "messages": [{"role": "user", "content": "Hello"}]
  }'
```

One exception matters if any of your scripts call the Admin API. Those requests refuse `anthropic-workspace-id`, so add the header everywhere except there.